**Q: I came across something called Content Studio for Claude. What is it, and who makes it?**

Content Studio is a plugin from TechWolf, listed on the Claude plugin marketplace at claude.com/marketplace/plugins/content-studio. Its listing describes it this way: "Content studio for managing thought leadership content with a visual editor, Claude Code skills, and utility scripts."

According to that description, the plugin has three kinds of parts: a visual editor, a set of Claude Code skills, and utility scripts. The skills handle LinkedIn posts, blog posts and opinion pieces, along with brainstorming ideas and reviewing how published posts performed. The marketplace page for Content Studio has an "Add to Claude" button.